A QA engineer has Claude test a furniture retailer's checkout, first in a desktop kiosk app and then on the website. He budgeted only for declaring the tools, yet his runs use many more tokens than that.

With Claude's computer use and browser use tools, what comes back from the tools costs tokens too. Screenshot and zoom images returned in tool results are billed as image input for both tools.

Non-image results add to the total as well. For computer use, tool execution results returned to Claude consume tokens. For browser use, text results do, such as accessibility trees, page text, and console or network entries.

His estimate needs three parts: the toolset definition overhead, the images returned during the run, and the other results that the tools send back to Claude.